**TypeScript, Claude Agent SDK. Want every skill enabled and the usual tools pre-approved. Snippet?**

Import `query` from `@anthropic-ai/claude-agent-sdk` and iterate over its messages:

```typescript
import { query } from "@anthropic-ai/claude-agent-sdk";

for await (const message of query({
  prompt: "Help me process this PDF document",
  options: {
    cwd: process.cwd(),
    settingSources: ["user", "project"],
    skills: "all",
    allowedTools: ["Read", "Write", "Bash"]
  }
})) {
  console.log(message);
}
```

The `settingSources` value loads Agent Skills (`SKILL.md` files) from the filesystem, `skills: "all"` lets Claude invoke each one that is discovered, and `allowedTools` pre-approves three tools that skills commonly need. Where you launch it matters, since `cwd` is `process.cwd()`. Start it within a project containing a `.claude/skills/` directory, either in the current directory or in a parent no higher than the repository root.